**Do I need a cleanup job for code execution outputs?**

*Our app has Claude produce a report file for every request. We never delete anything, on the theory that old ones age out with the sandbox. Correct?*

That theory mixes up two lifetimes. Container data for Claude's code execution tool, such as execution artifacts, uploaded files and outputs inside the server-side sandbox, is retained for up to 30 days. Files that code execution creates in the Files API follow a different rule: they persist until you delete them.

Your reports in the Files API therefore stay there after the 30-day container window, and you can still fetch them with `GET /v1/files/{file_id}/content`. If you want old reports gone, your application has to delete them, so a cleanup job is the right idea.